**Q: sec-default blocks lookalike plugin names at `tool.register`, but MCP servers declared in a plugin's own manifest aren't touched by that check, are they?**

Right, they are unaffected. Claude Code's engine connects a plugin's own MCP servers from its manifest, so they never go through `tool.register`. What the sec-default mod refuses at that event is a plugin in the `user` tier (where a person's installs sit) whose name reads as a plugin the organization seats itself: one in `prependPlugins` or `appendPlugins`, or an id that managed `enabledPlugins` turns on, by `true` or by a version list. It also refuses a name that reads as an MCP server declared in such a plugin's manifest, which the engine spells under the plugin's scope as `mcp__plugin_<plugin>_<server>__`.